**Web search: disabling counts as a toggle**

Web search on the Claude API invalidates the system and messages prompt caches whenever it is toggled, and switching it off is a toggle just as switching it on is. A separate warning applies on models with preserved thinking, where editing the tools also invalidates the thinking blocks after the edit. Adding the web search tool and then sending those blocks back can return a 400 error, which is avoided by changing tools through an appended message.